The Meridian Connector for QuickBooks listing on the Claude marketplace includes a first-person remark from its author about the most extreme thing they attempted with the plugin. The author wrote that the craziest use case they tried was "Clone the contents of QBO A into QBO B", and that it worked. QBO is short for QuickBooks Online. The result is the author's own report of what they tried.